Video editors working with a Claude API assistant start by cutting clips and later move on to colour grading. At that point the app rebuilds its `tools` array, removing the trimming tools and inserting the grading ones, and the next request pays full input price on a long conversation.

Prompt caching matches on an unchanged prefix, and editing `tools` changes that prefix. On models that run the preserved-thinking check, the edit also invalidates the model's earlier thinking blocks.

The append-only way to change the tool set is a pair of block types: `tool_addition` brings a tool in and `tool_removal` takes one out. The `tools` field keeps the bytes that it had at the start of the session, so the cached prefix survives the move to grading. These blocks are available on some models only, so check support for the model that the app calls.